An order lookup that shows up in the transcript yet never ran, and that is still there several turns later, points to a known failure on the Claude API. With thinking off, Claude Opus 5 sometimes puts the call in its ordinary text. Nothing placed there is executed, and the history keeps it for subsequent turns. This is a tool call in text, and switching to adaptive thinking with reduced effort addresses it.